**Q: I figured the more complete the better, so I wasn't going to put any limits on my call themes prompt in Claude Cowork. Any reason to mention who's reading it or how long it should be?**

Both details change what you get. Naming the audience, in this case product and marketing, tells Cowork to write a brief instead of a spreadsheet, and to open with what those teams act on rather than a raw dump of clusters. Asking for one page forces Cowork to rank themes by frequency, which keeps the long tail of one-off mentions from burying the three themes that matter. A single sentence covers both: "Write the one-page themes brief to the folder for product and marketing."